**Reply to a dashboard proposal: "controls passed per week"**

You proposed a chart that counts passed security controls, fed by the OCSF 1.6.0 events (Open Cybersecurity Schema Framework, an open schema for security events) that we build from `org_security_control_attestation_updated` activities in Anthropic's Compliance API. These events cannot back that title.

They are Entity Management events, with `class_uid` `3004` and `category_uid` `3` (Identity & Access Management) as constants. That class reports an operation on a managed entity, and the entity in this case is our organization's attestation for a control. An `attested` event describes it like this:

```json
{
  "class_uid": 3004,
  "category_uid": 3,
  "activity_id": 1,
  "type_uid": 300401,
  "severity_id": 1,
  "entity": {
    "type_id": 99,
    "type": "Security control attestation",
    "uid": "mdm_chat_required_organization",
    "data": { "status": "completed" }
  }
}
```

`entity.type_id` `99` means Other, the `type` text is fixed, and `entity.uid` is the activity's `control` copied as is. The word `completed` is the value that a person attested. It is a statement, not a test result, so Anthropic's mapping forbids translating `status` into `status_id` or into any pass or fail value.

A table of attestations would be accurate, with these columns:

- Control: `entity.uid`
- Attested value: `entity.data.status`
- End date: `entity.data.review_date`
- Earlier value: `unmapped.previous_status`
- What was done: `unmapped.action`

All five hold the activity's values unchanged. Current details live under `entity.data`, while the prior value and the raw action live under `unmapped`.